**Q: Is there anything in ClaudeForFoundationModels for tying a request to a particular user? I don't know what the feature would be called.**

The feature to look for is attribution of requests to a user profile. ClaudeForFoundationModels (the anthropics/ClaudeForFoundationModels repository) added it in version 0.2.0, released on 2026-09-09, where it was listed as "attribute requests to a user profile".

Version 0.1.4, released on 2026-07-24, came before this addition. If that is what you have installed, note that 0.2.0 also included a breaking change, which adopted Xcode 27 beta 5 and began replaying assistant turns as the API sent them. Server-side fallbacks were added in the same release.